# Rollout plan: one summarizer, three platforms, Claude Haiku 5.5

**Why now.** Our summarizer is configured for Claude Haiku 3.5 on the Claude API, Amazon Bedrock, and Claude Models on Google Cloud (Google managed). That model is retired on all three, as is Claude Haiku 3, so shifting traffic between these platforms won't avoid the migration.

**Phase 1: the changes Claude Haiku 4.5 code also needs.** Starting from an older Haiku model doesn't skip this work; it comes first. For our Messages API requests it includes dropping `temperature`, `top_p`, and `top_k`, ending `messages` with a user turn in place of an assistant prefill, selecting content blocks by `type`, and recounting tokens.

**Phase 2: the additions for Claude Haiku 3.5 and Claude Haiku 3.** These cover model IDs, tool versions, stop reasons, trailing newlines, and prompts. The summarizer uses no tools, which leaves three items.

1. *Platform configuration.* On Claude Models on Google Cloud (Google managed), `claude-3-5-haiku@20241022` becomes `claude-haiku-5-5`. The Claude API deployment also uses `claude-haiku-5-5`. The Amazon Bedrock deployment takes the Claude Haiku 5.5 ID listed for Bedrock.
2. *Response handling.* The shared parser reads `stop_reason`, the field that reports why output ended. Add handling for `model_context_window_exceeded` and `refusal`.
3. *Prompt review.* Claude 4 and later models have a more concise, direct style and need explicit direction. State the wanted length and structure of a summary in the prompt for Claude Haiku 5.5.

**Sign-off.** Each platform owner confirms both phases before the deployment is marked done.